# Side by side: sending a message and running an agent session

The Claude API, a RESTful API at `https://api.anthropic.com`, gives code two different ways to put Claude to work. One is direct access to Claude models. The other is Claude Managed Agents, where agent sessions run in managed cloud sandboxes. Both start from the same prerequisites, a Claude Console account and a way to authenticate.

| | Direct model access | Claude Managed Agents |
| --- | --- | --- |
| Main call | `POST /v1/messages` | `POST /v1/sessions` |
| API name | Messages API | Sessions API |
| Purpose | Conversational interactions with Claude | Stateful agent sessions in managed cloud sandboxes |
| Related APIs | Token Counting | Agents, Environments |
| Listed as beta | No | Yes |

On the direct side, the Token Counting API at `POST /v1/messages/count_tokens` measures a message in tokens ahead of sending, which helps keep costs and rate limits in hand.

On the managed side, each supporting API describes one part of the setup. The Agents API defines the agent configuration, which is versioned and can be reused, through `POST /v1/agents` and `GET /v1/agents`. The Environments API handles the sandbox templates for sessions, through `POST /v1/environments` and `GET /v1/environments`. A session's events are streamed from `GET /v1/sessions/{id}/events/stream`.

All three managed-agent APIs (Agents, Sessions and Environments) are in beta, and beta features of the Claude API are reached with beta headers. The Messages, Message Batches, Token Counting, Models, Files and Skills APIs do not appear on the beta list.

A chat feature in a language-learning app matches the left column. A stateful agent that needs a sandbox to work in matches the right one.